Tomasz has one afternoon to prototype a helper that answers questions about farm equipment documents with Claude on Vertex AI. The files vary widely, and he wants the quickest dependable way to slice them so that relevant slices can be retrieved into a prompt, the pattern known as RAG (Retrieval Augmented Generation).

Size-based chunking suits his deadline. It divides a document into chunks of approximately equal character or word count. Of the main chunking approaches it is the most straightforward: easy to implement and reliable across different document types.

He should expect two downsides. Words get cut off mid-sentence, and chunks can lose important context. A slice listing torque values, for instance, might not include the section header that explains which machine the values describe. Adding overlap, so that each chunk includes some characters from its neighbors, is the remedy for these problems.